**I want my Inference hooks server to inspect system prompts and run its own analysis on attached images. Will those be in the payload?**

Neither one will be in prompt or tool call frames. With Inference hooks for Claude Enterprise organizations, those frames are the payloads sent to your AI security server, the HTTPS service that returns allow or deny verdicts, for the `prompt` and `tool_call` events. They never contain system prompts, raw file bytes or raw image bytes.

What your server can evaluate in them is the text of messages, tool calls along with their results, and text that was extracted from attachments. Whole files are handled separately: they appear only in file frames, under the beta file checks, and only if an Owner turns on **Send file content**.